A list of permitted tool names turns into a set of named keys when a Claude Messages API request migrates to the current format of the beta MCP connector, which connects to remote Model Context Protocol (MCP) servers. Two edits produce the result, both in an MCPToolset in `tools`: disable tools through `default_config`, then enable each permitted tool under its name in `configs`.

```json
{
  "type": "mcp_toolset",
  "mcp_server_name": "example-mcp",
  "default_config": {"enabled": false},
  "configs": {
    "example_tool_1": {"enabled": true},
    "example_tool_2": {"enabled": true}
  }
}
```

This allowlist pattern stands in for `tool_configuration.allowed_tools`, the deprecated array of `mcp-client-2025-04-04`.